**Q: I just rolled out managed settings for Claude Code ahead of our HIPAA setup. How can I tell they loaded on a machine?**

On a computer that has the settings, run `claude`, sign in with a Claude Enterprise account, and enter `/status` at the prompt. Two lines give you the answer:

- **`Setting sources`** should list `Enterprise managed settings`, followed by the source in parentheses, such as `(file)`.
- **`Allowed providers`** should read `Anthropic API (managed allowedProviders)`.

The second line relates to the `allowedProviders` key, which the recommended settings set to `["anthropic"]` to block cloud providers and gateways. If `Setting sources` doesn't list the managed entry, or the `Allowed providers` line is missing, investigate whether the policy is in force on that computer. This check confirms your managed settings, which apply whether or not the HIPAA configuration itself is in effect.